**Q: Our support customers write in from lots of countries and hate waiting. How does Intercom's AI agent do on languages and speed?**

Intercom's Fin AI agent, an automated customer support agent powered by Claude, supports over 45 languages. On speed, Anthropic's guide "Building effective AI agents" reports that Fin cuts response times from 30 minutes to seconds. The guide lists Fin as its example of high-resolution automated support at scale, and alongside the language and speed figures it gives a 51% average resolution rate before customization and rates of up to 86% across over 25,000 customers.